A design-system owner, Hannah, is writing her own request for Claude to audit screens, and she wants to know which ingredients matter before she adapts the wording. In Claude Cowork, the design drift review prompt asks Claude to list every place a screen or PR drifts from "tokens, components, spacing, or interaction patterns, rate the severity, and suggest the system-compliant fix. Skip anything that already matches."

Four choices make it work. Naming tokens, components, spacing and interaction gives Claude an explicit checklist. Requesting a severity for each finding tells triage what to fix this sprint. Stating what to leave out keeps the report to real work, with no noise. The fourth choice sits outside the wording: the reference files go in the working folder, so Claude reads the tokens and component inventory instead of relying on memory. Hannah keeps all four in her version.